`mcp__plugin_<plugin>_<server>__<tool>` is the name Claude Code gives a tool from an MCP server that a plugin declares. A `query` tool on the `db` server of `my-plugin` is therefore `mcp__plugin_my-plugin_db__query`. A hook that should fire on that tool needs the full name in its matcher:

```json
"matcher": "mcp__plugin_my-plugin_db__query"
```

A matcher on the server name alone never fires.